**How many workflow runs can a session have?**

Over its whole life, a Claude Managed Agents session (beta) can start any number of workflow runs, each one an execution of a multi-agent program that the agent wrote. The constraint is on how many are open together: 10 by default, including runs that are idle. When the agent tries to start an eleventh under that default, the server refuses, and the tool call returns an error to the agent. The client learns of the refusal from a `workflow_run.error` event whose `error.type` is `max_workflow_runs_error`.